Sofia is adding checks to a cloud-related code path in Anthropic's Python SDK. One check fails when no region can be found anywhere, and another fails when a caller passes a number where text was expected. She needs to pick an exception for each.

The CLAUDE.md guide in anthropics/anthropic-sdk-python splits errors by cause. An error caused by logic specific to the SDK or the API is an `AnthropicError` subclass. Its examples are credentials, a region or a project that can't be resolved from the arguments, the environment and cloud config; a failed token exchange; and a missing extra.

An error that any Python library would raise the same way is the builtin: `TypeError` for an argument of the wrong type, and `ValueError` for an out-of-range value or for arguments that can't be combined. Sofia's region check raises an `AnthropicError` subclass, and her type check raises `TypeError`.